A tester at a brokerage counts the files left after generating a company snapshot and finds fewer than the ten listed in the skill's table of file schemas. He is ready to log a bug.

He should first check the audience. The tear-sheet skill in the S&P Global plugin (GitHub repository anthropics/financial-services) saves retrieved data to intermediate files in `/tmp/tear-sheet/`, but it does not require every file for every audience type. The skill's reference files define which query steps apply to Equity Research, IB/M&A, Corp Dev or Sales/BD, and files not relevant to the current audience need not be created. For example, `consensus.csv` serves only Equity Research.

A gap matters when a file expected for that audience is missing or empty. In that case Step 3c, Verify Data Files, has Claude print a warning and continue.